Stopping a Claude Tag plugin from loading in Slack depends on doing things in order. Bundles load plugins into Claude's sessions, and the beta Claude Tag API (Claude Enterprise only) can list and edit them. Start by taking the plugin out of any list your pipeline sends, so it isn't added back. Next, list your Bundles, read each one's plugins, and remove the plugin from each Bundle holding it. Where the API refuses to change a Bundle, remove it in claude.ai, which also covers attachments outside your Bundle list. A session already running might keep the plugin even after all removals.